Kenji, an account executive, has been working with Claude in one long thread about a renewal since Monday. On Wednesday his admin announces that Gong is connected. A teammate starts a fresh thread and gets call summaries right away, but in Kenji's thread Claude doesn't reach for Gong, and he suspects something is broken.

The difference comes from how Claude Tag handles a newly added connector, the link that lets Claude reach a service such as Gong. New threads pick up the connector on their own. In an existing thread, the user asks Claude to use the service by name. Kenji can stay in his thread and write:

```text
@Claude use Gong to pull the call summaries for this renewal.
```

He can also open a new thread. Either way, the channel has to be one where the Gong connector is on.